An agent at a bicycle retailer cancelled a customer's order, and the support supervisor wants to know which message set that off and why the agent chose cancellation.

What she is asking for is decision explainability. Anthropic's Zero Trust for AI Agents guide defines it as being able to trace any agent action back to its triggering input and explain why the agent chose that response. Her test has two steps: find the input behind the cancellation, then account for the choice the agent made.

The guide is firmest about regulated industries handling financial, health, or personal data, where it says this explainability "is not optional." It lists three things explainability enables: compliance demonstration, incident investigation, and customer trust. The supervisor's inquiry into the cancelled order is a small case of incident investigation.